**Installing the Anthropic PHP SDK for OpenTelemetry**

`anthropic-ai/sdk` is the Composer package of the Anthropic PHP SDK. The OpenTelemetry setup installs it together with `guzzlehttp/guzzle` at the constraint `^7`:

```bash
composer require "anthropic-ai/sdk" "guzzlehttp/guzzle:^7"
```

Where the application doesn't use the OpenTelemetry SDK yet, one more command installs it with a console exporter, which prints spans (records of traced operations) to the console:

```bash
composer require open-telemetry/sdk
```